`gsc-api-bounded-pagination` belongs to GSC (Search Console) Optimizer - Automations.app, a Claude marketplace plugin for Google Search Console work. As its listing describes it, the skill plans a reproducible daily extraction from Search Analytics. The plan covers pagination with `rowLimit` and `startRow`, a request budget, and boundaries for retry and deduplication. Paginated query results, meaning results retrieved in successive pages, are one of its stated uses.